Drafting a unanimous written consent requires knowing who must sign, which state's notice requirements apply, and how the company words its resolutions. Board composition supplies the signatory list, and the state of incorporation determines the notice rules. These details, along with the house resolution language, where the consents repository is located, and the scope and limits of written consents, sit under the `## Board & Secretary` heading of `~/.claude/plugins/config/claude-for-legal/corporate-legal/CLAUDE.md`. That is where `/written-consent`, a skill in the corporate-legal plugin of Anthropic's claude-for-legal repository, loads them from.